**Q: Since we get Claude through Microsoft Foundry, I figured only Microsoft's terms matter and Anthropic's don't touch us. True?**

No, Anthropic's terms apply to you as well. In Claude in Microsoft Foundry, Anthropic acts as an independent processor for Microsoft. Customers who use Claude through Foundry are subject to Anthropic's data use terms, published at https://www.anthropic.com/legal. Anthropic also provides its safety and data commitments for this offering. Paying through the Azure Marketplace and calling Azure-native endpoints doesn't take Anthropic out of the picture: under both hosting options, "Hosted on Azure" and "Hosted on Anthropic", the service is operated by Anthropic. Include Anthropic's data use terms in what you read before adopting it.